**Say I run a small food stall on Grab and I'm not great with the app. Would the AI assistant help with everyday hands-on stuff?**

Yes, Grab's Merchant AI Assistant, which is powered by Claude, covers that kind of help in two ways described in Anthropic's Grab case study. One is practical guidance: the Assistant detects when menu photos are missing and walks the merchant through adding them step by step. The other is operational support, meaning guidance on finding your way around the GrabMerchant app and the platform's features.